**The OAuth callback URL in a Zoom Phone app**

When a Zoom Phone integration uses user OAuth, it must be configured with an OAuth callback URL. The place to look that URL up is the OAuth redirect/allow list in Zoom Marketplace. In the standard `.env` keys documented by the Zoom Phone skill of the Zoom plugin for Claude (partner-built, in the anthropics/knowledge-work-plugins repository), the variable that stores the callback URL is named `ZOOM_REDIRECT_URI`.

```
# OAuth callback URL, required for user OAuth
ZOOM_REDIRECT_URI=
```